A developer who already knows the retention terms for structured outputs on Claude Platform knows them for a second feature as well. Those terms are qualified zero data retention (ZDR): no storage of prompts or of Claude's outputs, caching of the JSON schema alone for as long as 24 hours after its last use, and restrictions for Covered Models. The second feature uses the same grammar pipeline as structured outputs. It is strict tool use, which means tools with `strict: true`.